**Questions and answers for a new Claude administrator**

*I just became responsible for Claude at my company. Where are the admin resources gathered?*
Claude Academy has a page called "Set up and govern Claude." It brings together material for rolling Claude out to an organization and spans identity, governance, spend, and enablement.

*Which governance topics have Help Center articles?*
Admins of a Claude organization will find articles on custom data retention controls, audit logs, and project visibility and sharing. Their titles are "Custom data retention controls," "Access audit logs," and "Project visibility and sharing."

*Is there a way to look at usage of Claude?*
Yes, on Team and Enterprise plans, Claude provides usage analytics. The Help Center describes the feature in "Usage analytics for Team and Enterprise plans."

*A team lead asked how to extend Claude. What should I read?*
Connectors are used to extend Claude, so begin with "Use connectors to extend Claude." Claude Academy's admin references also include "Use enterprise search," a separate Help Center article on enterprise search.

*We are an Enterprise organization. What covers the new unified Claude experience?*
An Enterprise organization can set up and manage it, and there are three places to read. For setup and management, the Help Center has "Set up and manage the new unified Claude experience for your Enterprise organization." For an admin-oriented guide, read "The unified Claude experience: what admins need to know." For security practices, the guide is "Claude Cowork and unified Claude security best practices."